**How to turn on auto-approval of policy proposals in NVIDIA OpenShell**

In OpenShell (as described in the v0.1.2 policy advisor guide), an agent whose network request is denied can submit a policy proposal, and each accepted operation becomes a chunk awaiting a decision. Automatic approval of chunks is opt-in. It is controlled by `proposal_approval_mode`, which is `"manual"` when nothing is set.

**Choose a scope.** For the whole fleet, set the value at gateway scope:

```
openshell settings set --global proposal_approval_mode auto
```

For one existing sandbox, set it at sandbox scope:

```
openshell settings set <name> proposal_approval_mode auto
```

For a sandbox you are about to create, this shorthand writes the sandbox-scoped setting at create time:

```
openshell sandbox create --approval-mode auto
```

If both scopes have a value, the gateway's value wins.

**Recognize an automatic approval.** With auto-approval enabled, the gateway approves a chunk only when its prover finds nothing new. The actor on the approval is `system:auto`, and the `CONFIG:APPROVED` audit event carries `auto=true`, `source=<mode>`, `prover_delta=empty` and `resolved_from=<gateway|sandbox>`. The agent's `/wait` call on the proposal returns approved in about 1 second. A chunk goes to `pending` for human review when the prover finds something or when the setting is `"manual"` or unset.

**Debug policy behavior locally.** Two read-only log files complement the sandbox's policy API. `/var/log/openshell.YYYY-MM-DD.log` is the shorthand log of sandbox activity and is the file that the `/v1/denials` endpoint reads. `/var/log/openshell-ocsf.YYYY-MM-DD.log` holds full OCSF JSON events and is useful for SIEM ingestion. That second file is written only when the `ocsf_json_enabled` setting is on, and `/v1/denials` does not use it.